A fitness studio analytics product is adding a feature in which Claude runs code to crunch class attendance numbers. Gym chains using the product already cover their chat usage through their own Claude organizations, and the developer has to decide how to route the new requests.

The chains pay through Linked billing, the beta Claude Platform OAuth feature in which your back end chooses, request by request, whether you or the customer pays. Billable code execution features can't be billed to a linked customer, and the Claude API answers such a request with a 400. So the back end should branch: requests that use billable code execution go out as ones the product's own organization pays for, while ordinary Messages API chat requests can stay marked for the chain.

Organizations that Anthropic has limited to billing customers can't self-pay model requests, which are refused with `linked_billing_required`.